A candle maker has a month of Instagram and Facebook captions ready and wants them queued up to go out on set days, without pasting each one in by hand. She uses HubSpot and wonders what her account needs before Claude can do this.

The canva-creator skill in Anthropic's small-business plugin, found in the GitHub repository anthropics/knowledge-work-plugins, includes a HubSpot Campaign Staging Reference for this job. Staging means scheduling social posts in HubSpot ahead of time. The reference sets three requirements. The account must be on HubSpot Marketing Hub Professional or a higher tier. Requests go to the base URL `https://api.hubapi.com`. Authentication uses a Bearer token, which can come either from OAuth 2.0 or from a private app token. Her first step is therefore to confirm her HubSpot plan, since lower tiers don't include campaign staging.